**`CLAUDE_CODE_IMAGE_THUMBNAILS` (Claude Code environment variable)**

`CLAUDE_CODE_IMAGE_THUMBNAILS` controls whether Claude Code displays image thumbnails in fullscreen rendering when it runs in the Ghostty or Kitty terminal. A value of `0` hides the thumbnails, and a value of `1` shows them. The variable requires Claude Code v2.1.346 or later. On macOS, Linux or WSL, export it before starting the program:

```bash
export CLAUDE_CODE_IMAGE_THUMBNAILS="0"
claude
```